**The SDK thread helper and bad turns: what it discards, what it may retain**

The SDK thread helper manages create and continue requests for Claude API message threads (beta, `message-threads-2026-08-12`). After a refusal, it needs no intervention to restart: it drops the refused turn, and its next turn opens a new thread. A response that doesn't match your schema is different, because the helper can hold on to it. Inspect the helper's params, and if the last item is that `assistant` message, take it out of `messages` before creating the new thread.